**HTTP 403 from a spend limit deletion**

A 403 status from the Claude API's beta Delete Spend Limit endpoint, `DELETE /v1/organizations/spend_limits/{spend_limit_id}`, can carry either of two endpoint-specific codes in `error.details.error_code`. One is `spend_limits_admin_api_writes_not_enabled`, for organizations that cannot retrieve, set or delete spend limits with an Admin API credential. The other code paired with status 403 on this endpoint is `sandbox_egress_restricted`.